**`user_location` in the web search tool config**

`tools.agent_toolset_20260401.configs.web_search.user_location` belongs to the `anthropic_beta_agent` resource of the Anthropic Terraform provider, which defines a Managed Agents agent. It supplies an approximate user location for localizing search results. All four of its fields are optional strings: `city` holds a city name, `country` holds a two-letter ISO 3166-1 country code in uppercase, `region` holds a region or state name, and `timezone` holds an IANA timezone identifier such as "America/Los_Angeles".

```terraform
user_location = {
  city     = "Los Angeles"
  country  = "US"
  region   = "California"
  timezone = "America/Los_Angeles"
}
```